Anders had a Claude Code session going in his terminal and had to step away from that window, yet he wanted to keep working with the same session from claude.ai.

Remote Control is the Claude Code feature for this, and the `/remote-control` command makes the current session available for Remote Control from claude.ai. The shorter alias `/rc` does the same:

```
/remote-control
/rc
```

His first attempt produced only a message, because he was signed out. Run in that state, the command prints that Remote Control requires a claude.ai subscription and tells you how to sign in. Anders has a subscription, so he followed the printed sign-in instructions and ran `/rc` again to make the session available.